The `github_repository` resource in Claude Managed Agents (beta) provides filesystem and git access only. It puts a clone of the repo in the session container, where the agent can edit files, commit and push with `git`. Generating pull requests is outside what the resource supplies on its own, so an agent that should open them also needs access to the GitHub MCP server.